An external auditor asks whether each coin's starting amount, adjusted for what came in, what went out and what was paid in fees, lands on the ending amount. Two tabs of the TRES Finance Ledger Reconciliation report test this. On Running Token Reconciliation, a non-zero Check (T) means the following for that asset:

```
Opening + Inflows - Outflows - Fees != Closing
```

Running Fiat Reconciliation applies the same test in fiat, and a non-zero Check ($) there means the fiat flow does not balance. The playbook of the `tres-report-analyzer` skill, part of the TRES Finance plugin for Claude Code, tells Claude to count the non-zero entries and report passing versus failing assets on both tabs. For the fiat tab it also asks for the total fiat gap.